**Agent started from the Console, but I live in the shell**

*I kicked off a Claude Managed Agents session and found it in the Claude Console. How do I hook my terminal up to that same run?*

Copy the session's ID from the Console and hand it to the `ant` CLI's connect command:

```bash
ant beta:sessions connect sesn_011CZkZAtmR3yMPDzynEDxu7
```

That attaches your terminal to the existing session. Two conditions apply: `ant` has to be version 1.32.0 or later, and the ID has to belong to a session in your workspace. The Console is one of three places to get the ID. The response returned when the session was created contains it, and `ant beta:sessions list` shows it too.